Kwame maintains a large Java service and needs to restructure code spread across many files. He dislikes jumping between his editor and a separate window to get help from an AI. Claude Agent, the coding agent JetBrains integrated into its IDEs, works directly within JetBrains' AI Chat interface. It reaches IDE functionality through the JetBrains MCP server, the component that gives the agent access to the IDE's features. According to Anthropic's case study on JetBrains, this native access lets developers navigate codebases, execute searches and apply refactorings without switching contexts. Kwame can stay in IntelliJ IDEA and handle the search and the refactoring from AI Chat.